**Same tag on lots of Etsy listings at once: possible with the Claude plugin?**

It is, through the bulk-edit-tags skill in Bulk Edit Listings for Etsy, a plugin in the Claude marketplace. That skill does three things across many listings at once: it adds tags, clears all their tags, or sets materials. Typical cases are wanting one tag or material on several listings, or applying seasonal tags. Each change comes with a preview and approval. The clearing option removes all the tags from the chosen listings.